Nineteen specialists plus one reference to the coordinator itself make a full team list in a Claude Managed Agents multiagent session (beta). The ceiling is 20 entries in total, and the coordinator, the agent that delegates, can be listed only a single time through `{"type": "self"}`. A second `self` entry is outside the limits even when the list is short. This list is the roster, declared in `subagents.predefined_agents` within the coordinator's top-level `multiagent` field.